A local table that copies "the last webhook received" into a status column can end up marking a deleted vault as merely archived. With Claude Managed Agents, `vault.archived` can land after `vault.deleted` even though the archival happened first. Sessions have the same hazard: the idle notification `session.status_idled` may come before the grader's `session.outcome_evaluation_ended`. The column should be filled from the fetched resource, with a `.deleted` event treated as final because nothing remains to fetch. Managed Agents webhooks carry no ordering guarantee.